Having a Google Cloud project and Google credentials is not the whole starting point for calling the Claude API that Anthropic runs there. A new customer also subscribes through Google Cloud Marketplace, turns on two services, and needs an organization with Anthropic. Those three items, one subscription, two services and one Anthropic organization, are the first-time setup for Claude Models on Google Cloud (Anthropic managed).